**Environment versus agent config: which one is shared**

An environment is the sandbox config in Claude Managed Agents, kept separate from the agent config that holds tools, skills, model and system prompt. Environments are shared across agents, so one of them can serve several agents. The first decision when setting up a job's environment is therefore whether to reuse or create, and the check for a suitable existing environment comes before making a new one.